**An older tutorial told me to send the 1M context beta for long prompts. Now I'm adding fallback credit for refusals. Is that header still earning its place?**

On a Claude model whose context window is 1M tokens, `context-1m-2025-08-07` has no effect, so you can stop sending it.

Remove it from both requests: the one that might be refused and the retry that redeems the credit token. Fallback credit (beta) requires the two requests to carry the same betas, apart from a short list of exemptions, and `context-1m-2025-08-07` isn't on that list. Sending it on only one of the two makes the betas differ, and the credit outcome reports a differing beta as `body_mismatch`.